`BetaOrganizationWebhookEndpoint` is the Claude API object that represents an organization webhook endpoint. Such an endpoint belongs to the organization rather than to one of the organization's workspaces. The object is what `GET /v1/organizations/webhooks/{webhook_endpoint_id}` returns. Organization webhook endpoints are in beta, require the header `anthropic-beta: webhooks-2026-10-07`, and are not available to organizations with HIPAA readiness enabled.